To highlight the passage behind one of Claude's sentences, an interface needs the document, the character range and the quoted words. With `"citations": {"enabled": true}` on the Claude API's web fetch tool, a text block can provide all three: `document_index` and `document_title` name the document, `start_char_index` and `end_char_index` mark the range, and `cited_text` gives the words. For fetched text documents, these fields arrive in entries of type `char_location` within the block's `citations` array. Citations are off by default.